**Issuers that express admin setup must reject**

Express admin setup, part of Enterprise Managed Auth for connectors on Claude Team and Enterprise plans, has Claude send an issuer to the connector's setup endpoint:

```json
{"ema_issuer": "https://identity.anthropic.com/issuers/<issuer-id>"}
```

The server must refuse an issuer that is registered to another customer's workspace, a workspace being a tenant in the developer's product. The error code for that case is `issuer_in_use`, returned with a `4xx` status. The server must also refuse any issuer that is neither a Claude issuer URL nor the workspace's own single sign-on issuer.